Forty property-management firms share one leasing assistant, and each firm uploads its own instructions and templates for Claude. To keep the firms apart, the developer prefixes every upload with a customer code and filters the list in application code.

A naming scheme creates no boundary on the Claude API. The uploads are custom Agent Skills, meaning folders of instructions, scripts and resources, and their isolation boundary is the workspace. Within one workspace, any API key with access can read, use and delete all custom Skills, whatever they are called. A multitenant platform built on the Skills API should create a separate workspace for each tenant, which gives each firm's Skills hard isolation from all other firms. On Claude Platform on AWS and Claude Models on Google Cloud (Anthropic managed), the cloud provider's IAM controls workspace access, so check those rules before relying on this design there.